**How to Get Started with Claude for Financial Services**

Claude for Financial Services is a solution that includes Claude Enterprise and connects Claude to financial data providers through Model Context Protocol (MCP) connectors. The steps below take an organization from first inquiry to working connections.

1. **Ask for pricing and implementation details.** There are two routes: contact Anthropic's Sales team or visit the AWS Marketplace. Questions about the product go to the Sales team.

2. **Check your data licenses.** Access to the connectors depends on two things together: Claude for Financial Services, and valid licenses to connect to the data providers you prefer. List the providers you plan to use and confirm a valid license for each.

3. **Work with your dedicated implementation team.** This team helps you connect the data sources that matter most to your workflows. It also trains your staff on how to get the most value from those integrations.

4. **Go through the implementation program.** The program lasts six weeks and includes FSI-specific training, part of the specialized training and support designed for financial professionals.

5. **Use the technical setup assistance.** Help with MCP server configuration is included with the product.

6. **Draw on the remaining support.** Claude for Financial Services also comes with best practices guidance for financial analysis workflows and with ongoing support for managing and optimizing integrations.

When planning how staff will use the product, keep its scope in view: Claude for Financial Services is meant for research and analysis and is not built to give investment advice.